**Code review: beta header on ordinary follow-up turns**

*A teammate's pull request adds `compact-2026-09-04` to normal chat requests that come after a summary. Those requests don't ask for summarizing, so I marked it as unnecessary. Who's right?*

Your teammate is. On-demand compaction, in beta on the Claude API, returns a signed `compaction` block that replaces the summarized messages. The `compact-2026-09-04` header is required on the request that asks for the summary and also on each later request whose `messages` include that block. What matters is whether the block is present, not whether the request asks for a new summary.

With the Anthropic Python SDK, a follow-up turn looks like this, where `history` begins with the block:

```python
response = client.beta.messages.create(
    model="claude-opus-5-6",
    max_tokens=16000,
    betas=["compact-2026-09-04"],
    messages=history,
)
```